`client_id_metadata_document_supported: true` is how an authorization server for a Claude connector advertises support for Client ID Metadata Documents (CIMD), which let Claude send a URL as its `client_id`. The property goes in the server's RFC 8414 metadata, served at the RFC 8414 well-known path. For the issuer in the lazy-authentication example, that path is `/.well-known/oauth-authorization-server`.

```ts
client_id_metadata_document_supported: true,
```

After a move to a real issuer, the property has to stay in that issuer's metadata if you want registration-free onboarding for Claude clients.